**Which credential do the service-account and federation endpoints in Claude's Admin API expect? I'm new and see both keys and tokens mentioned.**

They expect an OAuth bearer token that carries the `org:admin` scope. Admin API keys are not accepted on the Workload Identity Federation (WIF) endpoints for service accounts, federation issuers or federation rules, and that applies to reads as much as to writes. To get an interactive token with the latest `ant` CLI:

```bash
unset ANTHROPIC_API_KEY
ant auth login --profile admin --admin
export ANTHROPIC_AUTH_TOKEN=$(ant auth print-credentials \
  --profile admin --access-token)
```

Unsetting matters because the SDK and CLI use the key rather than the token while `ANTHROPIC_API_KEY` is set. The sign-in makes `admin` the active profile for your other shells too, so switch back afterward.